**`/login`, `ANTHROPIC_API_KEY` and `claude setup-token` for expired logins in `-p` mode**

`/login` signs you in again at the Claude Code prompt, so repairing an expired login for non-interactive mode (`-p`) starts with an interactive session. Run `claude` in the same environment as the failing command, complete `/login`, and then rerun the `-p` command.

`ANTHROPIC_API_KEY` and `claude setup-token` cover automation that has no way to sign in interactively. The first is an environment variable that authenticates with an API key, and the second generates a long-lived token:

```bash
claude setup-token
```